`settings.local.json` holds your personal setting overrides for one project in Claude Code. It lives in the project's `.claude/` directory, uses the same JSON format as `settings.json`, and is project-only, so it has no global counterpart. The file is not meant to be committed. Its purpose is to keep personal overrides out of git, and it is gitignored when Claude Code saves a setting to it.